**Q: Middle mouse button in the Claude Messages API browser toolset: supported?**

It is, through the tool named `middle_click`. The tool performs a middle-click either at a viewport coordinate or on an element identified by reference.

A viewport coordinate is a point measured in pixels from the left and top edges of the browser viewport, in the same frame as a full-viewport screenshot. An element reference is a value such as "ref_7" returned by an earlier `read_page` or `find` result. References are scoped to the tab that produced them and become stale after navigation or a major re-render.

The call is represented by a `BrowserMiddleClickToolUseBlock`, which has `name: "middle_click"`, `toolset_name: "browser"` and an `input` of type `BrowserMiddleClickInput`.